Semantic versioning, or SemVer, is the versioning scheme of the Anthropic Rust SDK (the `anthropic` crate), and the SDK follows it in the form that Cargo defines. Cargo's definition is published at https://doc.rust-lang.org/cargo/reference/semver.html. The SDK is in beta, and a minor release that comes before version 1.0 can include breaking changes.